Where is the list of new permission names, and can the old ones be deleted? A developer at an architecture studio needs both answers before moving self-hosted Claude Managed Agents to 0.20.0. The studio's own authorization service (a policy engine) replaces the built-in roles, and 0.20.0 renamed some actions and split others.

The table of names is in the documentation inside the new release's archive; searching it for `authorizer@v1` finds it. Before upgrading the servers, the developer adds those names to the service's rules and grants.

Each rule that matches actions by a pattern needs a review too. A rule allowing every `list` action, for example, lets people read each other's memories in 0.20.0.

The old action names should remain in the rules for as long as the studio might roll back, because the old release still uses them.